**One of our buckets gets nothing but Transcripts and Safety Cases from Claude. Is subscribing to `external_storage.failed` enough to monitor it?**

No. Don't rely on `external_storage.failed` or `external_storage.recovered` for a customer-owned storage bucket that receives only Transcripts and Safety Cases.

These organization webhook events (beta, Claude API) are started only by Anthropic's daily bucket check, which covers two kinds of bucket:

- Each bucket that a workspace uses for Sealed Safety Data.
- Each bucket in the `draining` status, meaning workspaces have stopped using it.

The second kind explains why an event can name a bucket you've already moved away from. For the bucket you describe, a quiet endpoint isn't evidence that it works.